# Questions and Answers: How project-artifact Finds and Places Pull Requests

Anthropic's project-artifact plugin builds project status pages in Claude Code. These answers describe what its skill prescribes when a project's workstreams are pull requests (PRs).

**A teammate opened a PR on one of the project's branches. Will it be found?**
Yes. Open PRs come from two `gh pr list --repo <repo> --state open` queries. One adds `--author <author>`, and the other adds `--search "head:<prefix>"`, which exists to catch PRs from teammates or bots on the project's branches. The results are combined and deduplicated by number. Each query requests the same fields:

```bash
--json number,title,url,headRefName,isDraft,mergeable,reviewDecision,reviewRequests --limit 100
```

**How is a PR assigned to a workstream?**
Claude relies on the project's own naming conventions, such as a branch named `<user>/abc-12-...` or a title containing `(ABC-12)`, together with the tracker's milestones.

**What if the match is uncertain?**
The PR is placed in a catch-all row with a note on the basis. It is not put into a guessed workstream.

**How does a reader see what depends on what?**
From the X.Y numbers. `X` rises when a PR is blocked on the stage before it, and `Y` marks PRs able to land in parallel within a stage. PR `2.0` requires all of stage 1 to be merged, whereas `1.1` and `1.2` travel alongside `1.0`. Because the numbers convey this, the skill says not to draw a DAG, a graph of the dependencies.

**Is the assignment stored anywhere?**
The page's `artifact-state` JSON has a `workstreams` array with one entry per PR, keyed `repo`, `number`, `workstream`, `draft`, `ci`, `unresolved` and `state`. Holding to those exact keys keeps diffs between renders clean, and the next refresh can report merges, new PRs, CI flips and review-thread movement without consulting the old prose.